**I handle the books for a small online store, and I heard that Bling MCP covers the money side too, like payables and receivables. True?**

That is correct. Bling MCP, the Model Context Protocol connector between a Bling ERP account and Claude, lists "Financial Health" among its key capabilities in the Claude marketplace. According to that listing, it gives visibility into daily revenue summaries, accounts receivable and payable, and cash flow. The financial tools that it names include `createAccountPayable`, `createAccountReceivable`, `listAccountPayables`, `getAccountReceivableBoletos` and `getBordero`. Both sides of the ledger appear in that list, with tools named for payables and tools named for receivables.